**New to Claude Tag. Where do I ask for a warehouse number, and what should my message say?**

Post your request in the thread where your team is already discussing the topic, and do that each time you need a number. Two things belong in the message: the metric and the time period. Asking for signups over the last month, for example, gives Claude both pieces. This assumes Claude Tag is connected to your data warehouse, since that connection is what lets Claude run the query and post the chart back into the thread.